`{"type": "compact_20260112"}` is the entry that enables threshold compaction, a beta feature of the Claude Messages API that summarizes older context once input tokens reach a threshold. The entry goes in the request's `context_management.edits` list, and the request also carries the beta header `compact-2026-01-12`. The two identifiers are spelled differently: the edit type has an underscore and the date run together as `20260112`, while the header separates its parts with hyphens. In Python SDK arguments:

```python
betas=["compact-2026-01-12"],
context_management={"edits": [{"type": "compact_20260112"}]},
```